A new autumn range of knitwear is about to go live in Callum's Shopify shop. He wants to announce it to people who agreed to hear from him, and later nudge earlier buyers to order again, but writing is not his strength.

He can turn to shopify-email-campaigns, one of the skills in the Claude marketplace plugin Shopify Sales & CRO Skills - Automations.app. The skill drafts permission-based email campaigns, meaning campaigns for recipients who have agreed to receive them. These can be promotional or aimed at repeat purchases, which covers both of Callum's goals.

Each draft is tailored to a specific Shopify product, collection or storefront URL, so the autumn collection can serve as the anchor. Uses for the skill include launches, seasonal offers, segments (groups within an audience), offers and copy. Callum's announcement is a launch and a seasonal campaign at once.